Before her team's design review, engineering lead Aisha needs a short checklist for judging the prototype assistant they have built. It answers questions well, yet nobody can say what it lacks compared with software that gets real work done.

She can draw the checklist from two Anthropic applications that serve as case studies for AI agents: Claude Code, the terminal-based coding assistant, and Computer Use, the tools that let Claude interact with a desktop environment. Together they demonstrate four key principles that make agents effective:

- Tool integration and usage
- Multi-step task execution
- Environmental interaction
- Autonomous problem-solving

Aisha can turn each principle into a review question. Does the prototype use tools, carry a task through several steps, interact with its environment and solve problems on its own? Examining how Claude Code and Computer Use show these principles can inform her team's agent development.